`customHeadersHelper` is a Claude Code settings key whose value is a command that prints a header as JSON. Use it to send a short-lived token in an extra header to an LLM gateway, the proxy your organization runs between Claude Code and the model provider. It is not the key for a credential carried in the `Authorization` or `x-api-key` header. For that case, set `apiKeyHelper`.